Twelve sample receipts, checked against the approval rules in a `policy.yaml` file, cover each branch of a policy in one of Anthropic's Claude Managed Agents examples. The set ranges from clear approvals and clear rejections to a couple of ambiguous receipts, where the intended outcome is escalation instead of a guess. These files form the `gate/` directory of the claude-cookbooks example data. They feed a roughly 3-minute demonstration of human-in-the-loop approval lanes built with custom tools, the notebook `CMA_gate_human_in_the_loop.py`.